A customer who receives a payment reminder sees the business owner's name on it, so the wording has to sound like that owner. For this reason Claude is instructed to read a shared voice profile first and to draft only afterward. The instruction comes from invoice-chase, the skill for following up on unpaid invoices in Anthropic's Small Business plugin (repository anthropics/knowledge-work-plugins).